# How to get a repository's Claude Code plugins working after you clone it

A repository can turn on Claude Code plugins for everyone through `enabledPlugins` in its `.claude/settings.json`:

```json
{
  "enabledPlugins": {
    "formatter@team-tools": true
  }
}
```

By default that entry alone isn't enough. When the project file is the only place a plugin is enabled, Claude Code doesn't load it at session start until you have installed it on your own machine.

1. **Confirm the state.** Open `/plugin` and look at the **Errors** tab. If the plugin's marketplace was on your machine when the session started, a line there ends in `isn't installed here`.
2. **Add the marketplace if you lack it.** The marketplace has to be on your machine before the install. Its source is in the `extraKnownMarketplaces` setting of the same `.claude/settings.json`; otherwise ask the project's maintainer.
3. **Install from a shell in the project.** Use the key exactly as `enabledPlugins` has it, in the form `<name>@<marketplace>`:

   ```shell
   claude plugin install formatter@team-tools --scope project
   ```

4. **Load it.** Run `/reload-plugins` in the open session, or start a new one.
5. **Cover your other clones.** A project-scope install has to be repeated in every clone you keep. Installing with `--scope user` covers all your projects instead.

To see the installed files, look under the plugins root, `~/.claude/plugins` unless `CLAUDE_CODE_PLUGIN_CACHE_DIR` is set. Each installed version has its own directory at `cache/<marketplace>/<plugin>/<version>/`, built from the marketplace entry name and the resolved version. The variable `${CLAUDE_PLUGIN_ROOT}` points there, so its value differs from one version to the next.